An online clothing retailer billed 1,000,000 last year but gave back 120,000 in returns, allowances and discounts. Its bookkeeper asks which sales figure to subtract product costs from. The formula reference in the 3-statement-model skill of the model-builder plugin, in Anthropic's anthropics/financial-services repository, is firm: "Gross Profit must be calculated from Net Revenue, not Gross Revenue."

```
Net Revenue - Cost of Revenue = Gross Profit
```

Gross Revenue is total revenue before any deductions. Net Revenue, also called "Net Sales" or simply "Revenue" on most financial statements, is Gross Revenue minus returns, allowances and discounts. Cost of Revenue is the direct costs attributable to producing the goods or services sold. The reference gives its reason: Gross Revenue overstates true top-line performance. The bookkeeper starts from 880,000, so a Cost of Revenue of 500,000 leaves Gross Profit of 380,000.